**True or false: five claims about getting started with MCP tunnels on Claude Platform**

An MCP tunnel connects Claude to a private MCP server. Judge each statement before reading its answer.

**"Anyone on Claude Platform can use MCP tunnels right away."** False. MCP tunnels are in research preview, and trying them starts with a request at https://claude.com/form/mcp-tunnels. The quickstart also calls for a Claude Console role that can manage MCP tunnels.

**"The server must expose a public port."** False. In the quickstart, Claude reaches the sample server at `https://echo.<your-tunnel-domain>/mcp` with nothing listening publicly. What the host does need is outbound internet access, along with Docker and Docker Compose.

**"OpenSSL may need installing."** True. Version 1.1.1 or later is required. It ships with macOS and most Linux distributions, while Windows users install it themselves and put the `openssl` binary on the `PATH`.

**"One tunnel is shared by all workspaces."** False. Each tunnel belongs to one workspace. On the Console's MCP tunnels page, `platform.claude.com/workspaces/default/resources/mcp-tunnels`, the workspace picker in the sidebar selects it; clicking **New tunnel** and supplying a name then creates the tunnel.

**"The quickstart is the production guide."** False. Its combination of Docker Compose and manual credential provisioning is the shortest route to a local test. It builds a tunnel stack of two containers, the proxy (`mcp-proxy`) and `cloudflared`, plus a sample MCP server. Production deployments are covered separately by Deploy with Helm and Deploy with Docker Compose.